A recipe-planning app written in PHP shows an agent's replies in a chat panel. Whenever the worker loses its connection and reconnects in the middle of a session, the developer worries about printing the same meal suggestion twice or losing track of what has already happened.

Claude Managed Agents, reached in the PHP SDK under `$client->beta`, exposes a session's events in two ways: a list of past events and a live stream. A safe reconnect uses both. First list the session's past events with `$client->beta->sessions->events->list($session->id)` and record each event's ID. Then tail the live events, meaning read them as they arrive, and skip any whose ID has already been recorded. An event can appear both in the history and on the stream, so the set of IDs is what stops the app from handling it a second time.